**`bash_code_execution_tool_result`: error content versus a failed command**

`bash_code_execution_tool_result` is the block in which the Claude API code execution tool reports a Bash call. For a tool error, its `content` has an error type and an `error_code`:

```json
{
  "type": "bash_code_execution_tool_result",
  "tool_use_id": "srvtoolu_01VfmxgZ46TiHbmXgy928hQR",
  "content": {
    "type": "bash_code_execution_tool_result_error",
    "error_code": "unavailable"
  }
}
```

A command that ran and failed looks different. Its `content` is a `bash_code_execution_result` with a non-zero `return_code` and error messages in `stderr`.